**Can someone give me a prompt to paste into Claude Cowork for turning strategy notes into a brief plus slides?**

Claude Academy suggests this one:

```
Turn the strategy notes into a formatted campaign brief: objective, audience, key message, channel plan, timeline, and success metrics. Then build a short deck from the brief to walk the team through at kickoff. Keep the voice consistent with our brand guidelines.
```

Run it with a working folder set: a folder on your computer containing the strategy notes, brief template and brand guidelines, which Claude can access through the Claude desktop app. The prompt works without the Marketing plugin, and Claude writes the brief and deck back to that folder.